**The first vendor memo Claude drafted was decent, but it doesn't read like ours, and I can't tell which parts need a closer look. Any tips?**

Each of those problems has a fix in Claude Cowork. To get your house style, drop an example memo you like into the working folder, the one holding the vendor's documents and your risk framework. Claude matches its structure and voice. To learn where to focus, add this to your prompt:

```
flag anything you're not confident about
```

The flagged items show you where to look first when you review the draft.